**Q: In the Zoom plugin's webhook docs, "Webhooks → REST API" means I make an API call first and then wait for a webhook, right?**

It runs the other way. In the webhooks subscriptions reference of the Zoom plugin (`partner-built/zoom-plugin` in Anthropic's knowledge-work-plugins repository), the Webhooks → REST API skill chain starts when your endpoint receives an event, and your app then calls the Zoom REST API to fetch details. "Skill chain" is the plugin's name for a workflow that combines webhooks with the REST API. The use case given for this chain is downloading a recording on completion. The same reference lists `recording.completed` as the event triggered when a recording has been processed and is available.